When does a postponed web fetch or web search actually run? In the Claude API, it runs as soon as your next request begins. This holds if you re-sent the assistant content after a paused turn, and it holds if you returned client `tool_result` blocks after a turn that mixed server and client tools. Only the way you continue differs between the two situations, which the API labels with the stop reasons `pause_turn` and `tool_use`.